`key`, as implemented by the example VNC driver in Anthropic's Computer Toolset Quickstart, accepts three kinds of input: a key name such as `Return` or `Page_Up`, a single character, or a chord such as `ctrl+s`. A letter under a held shift is not handled, so `shift+a` types `a`. The driver's clicks have two rules of their own. A click without a coordinate acts where the pointer last was, and a modifier chord given in a click's `text` is held during the click.